**Okta, Amazon and Anthropic in MCP authorization leadership**

Three organizations are represented among the people who initially facilitate authorization work for the Model Context Protocol (MCP). Anthropic's Paul Carleton holds one seat, Okta's Aaron Parecki another, and Amazon's Darin McAdams the third. All three share the same role, Facilitator, and the same term, Initial, in the MCP Authorization Interest Group, the chartered venue where implementers, identity-provider vendors and security practitioners discuss authorization.